**Why a Claude Code subagent setting can be silently ignored**

A subagent file may load with no complaint from Claude Code while one of its frontmatter settings has no effect. A likely cause is the field's spelling: unrecognized fields are skipped without any error message. Compare each multi-word key character by character with its exact name, for instance `disallowedTools` or `maxTurns`. The naming convention these keys follow is camelCase.